**Glossary: terms for reading the Claude Platform Skills API**

**Skill.** The top-level resource of the Skills API, addressed under `/v1/skills`.

**Skill version.** One version belonging to a particular skill. A version has no top-level path of its own in this API. Create Version, List Versions, Get Version and Delete Version are all reached through the parent skill, so each of their paths starts with `/v1/skills/{id}/versions`.

**`{id}`.** The path parameter that identifies a skill. It keeps that meaning inside version paths: in `/v1/skills/{id}/versions`, the `{id}` is the skill whose versions you are working with.

**`{version}`.** The path parameter that picks out one of a skill's versions. It never appears alone. Exactly two operations use it, Get Version and Delete Version, and both need `{id}` as well.

**Collection path.** A path that stands for a group of items. The API has two: `/v1/skills` for skills and `/v1/skills/{id}/versions` for the versions of one skill. Each accepts `POST` to create an item and `GET` to list items.

**Single-item path.** A path that ends in an identifier and stands for one item. These are `/v1/skills/{id}` and `/v1/skills/{id}/versions/{version}`. Each accepts `GET` to fetch the item and `DELETE` to remove it.

**The four verbs.** Create, list, get and delete. The Skills API applies the same four to skills and to skill versions, which gives eight operations in total.

**Get Skill.** `GET /v1/skills/{id}`, which returns one skill.

**Get Version.** `GET /v1/skills/{id}/versions/{version}`, which returns one version of the skill named by `{id}`. Get Skill and Get Version are the API's two single-item fetches; the other two `GET` operations are lists.